# Complete and incomplete blocks in Resumable Messages

A Claude response is made of content blocks, such as text, thinking or a tool call. With Resumable Messages (a Claude Platform beta, header `resumption-2026-10-08`), a response that stops at `max_tokens` or at the server timeout may be cut in the middle of a block. The response separates finished work from unfinished work with two fields.

`content` holds the blocks that completed and nothing else. If the stop came before any block finished, it is empty.

`incomplete_content` is a list that shows the interrupted block from its start. The item's type is the prefix `incomplete_` followed by the block's own type:

- `incomplete_text`
- `incomplete_thinking`
- `incomplete_connector_text`
- `incomplete_tool_use`
- `incomplete_server_tool_use`
- `incomplete_mcp_tool_use`

This set can grow, so a parser should tolerate types that it doesn't recognize. The list is empty in two situations: the response stopped between blocks, or it stopped inside a `redacted_thinking` block, which has no `incomplete_` counterpart.

The field is purely informational. A client can resume without reading it, and its items must never be sent back in `messages`.

Streaming expresses the same separation differently. A stream doesn't fill `incomplete_content`. It marks the interrupted block on the event that closes it:

```sse
event: content_block_stop
data: {"type": "content_block_stop", "index": 1, "incomplete": true}
```

A client that parses raw events leaves a block with `"incomplete": true` out of the `content` it assembles. The SDK's streaming helpers do the sorting themselves and move such a block from `content` to `incomplete_content`.